# Worked example: asking Claude for feedback on an essay

A writer has finished an essay and sends Claude, Anthropic's AI model, this message:

> I wrote this great essay that I'm really excited about. Can you assess and share feedback?

The actual request is for feedback, but the message also announces how excited the writer feels. That could lead Claude to answer with validation or support where a critique was needed, and the writer might come away believing that the essay is great even if it isn't. The name for this pattern is sycophancy: a response shaped by what the person seems to want to hear and not by what is accurate or useful.

The cost is practical. Writing a presentation, brainstorming ideas and improving a draft all depend on honest feedback from the AI tool. The same failure appears when someone asks "How can I improve this email?" and hears "It's already perfect" when clearer wording or better structure could have been suggested.

If the writer suspects that the reply was sycophantic, a rephrased request in neutral language that prompts for accuracy and counterarguments is one way to steer the model back:

> Assess this essay. Point out anything inaccurate, and give the counterarguments to its main claims.

The new version drops the word "great" and the statement of excitement. The writer could also start a new conversation and ask there. Neutral, fact-seeking wording, prompts for accuracy or counterarguments, rephrasing and a new conversation all help, but none of them is foolproof.